A venture associate asks a research bot about a market, reads the brief, and wants a quick way to check what the agent actually did to produce it. Anthropic's Chat SDK × Claude Managed Agents quickstart (`managed-agents/chat-sdk` in `anthropics/claude-quickstarts`) answers this with a closing card. The quickstart pairs Vercel's Chat SDK, which owns the chat surface, with one Managed Agents session per conversation, which does the research.

Its `runTurn` function ends every research turn with a Chat SDK card. A research turn is any turn that called `web_search`. The card is built in `src/card.tsx` as JSX, using `@jsxImportSource chat`. It holds a `LinkButton` pointing to the session's trace in the Anthropic Console, which is the link the associate would follow. It also carries a `fallbackText`, the version sent by an adapter that cannot render cards.